In the Python, TypeScript, and Go Anthropic SDKs, the environment worker of a Managed Agents self-hosted sandbox produces an OpenTelemetry span for each tool that it runs and each request that it sends. It groups them under one `anthropic.environment.work` span per work item. To receive them, set up SDK tracing in the process that runs the worker, and allow network traffic from the sandbox to your observability platform or OpenTelemetry Collector.